**Prerequisites for Claude Platform on AWS in Claude Desktop on 3P**

Claude Platform on AWS, the Claude API operated by Anthropic and billed through an AWS account, has three prerequisites as a provider for Claude Desktop on 3P:

- Claude Desktop 19.9903.0 or later on each device.
- A Claude Platform on AWS workspace. Record its ID and region, both shown in the AWS Console under **Claude Platform on AWS > Workspaces**.
- Outbound web identity federation, which is turned on once for the AWS account.